Marek is filing a bug report about an MCP (Model Context Protocol) server he tested with the MCP Inspector. He needs the Inspector's version number and the list of command-line client options, but `mcp-inspector --help` shows him only a short text about the launcher.

The `mcp-inspector` binary is a launcher for three clients (web, CLI, and TUI). With no mode flag, `-h` or `--help` prints the launcher's own help and exits. With a mode flag, the help flag is forwarded to that client.

`-V` or `--version` appears in the launcher's help, yet the launcher does not act on it. It forwards the flag to the selected client, which prints the Inspector version.

```bash
mcp-inspector --cli --help   # the CLI's help
mcp-inspector -V             # version, printed through the web client
mcp-inspector --cli -V       # version, printed through the CLI
```